**What does the privacy-legal cold-start interview ask about regulations, and what uses the answers?**

The interview, a skill of the privacy-legal plugin in Anthropic's claude-for-legal repository, maps your regulatory footprint with three questions. It asks which regulations actually apply, offering GDPR, CCPA/CPRA, HIPAA, FERPA and sector-specific rules as examples. It asks whether any regulators know you by name, through open inquiries or consent decrees. It also asks where the data physically lives: US only, EU, or multi-region.

Two other skills consume the list of regulations. `/reg-gap-analysis` diffs every new regulation against it to see whether the new rule reaches you, and `/use-case-triage` uses it to spot which regimes apply to a new processing activity.